Risk detection in self-hosted Claude Managed Agents sends email when a daily check finds new high-risk sessions and when it pauses an agent. Seven environment variables correspond to the settings behind that email. `CMA_MAIL__HOST` and `CMA_MAIL__PORT` match `mail.host` and `mail.port`. `CMA_MAIL__FROM` and `CMA_MAIL__RECIPIENTS` match `mail.from` and `mail.recipients`. For signing in to the SMTP server, `CMA_MAIL__USERNAME` and `CMA_MAIL__PASSWORD` match `mail.username` and `mail.password`. The address used for links in alerts is `CMA_CONSOLE__URL`, whose setting name is `console.url`.